**Why a plugin that passed can't be installed yet**

People can install a plugin from the Claude directory only after its status in the developer portal reads **Published**. Between passing and going live there is a stage in which the version still has to be published, either by the directory on its own, by the developer, or by an Anthropic reviewer. The card under the status names which one acts. A plugin bundle at this stage is shown as **Approved**.